No deck that Claude has edited should be treated as finished until a person has looked over the changes. The same person should compare the result against the organization's brand guidelines to confirm that it conforms. Both checks belong to the best practices for Claude for PowerPoint, the add-in available on Pro, Max, Team, and Enterprise plans.